A small team calls the Claude API over raw HTTP from an in-house warehouse tool, with no SDK. After any failure, their code sleeps one second and tries again forever.

A better model is what the Claude API SDKs do. Before a retry, an SDK checks the response for a `retry-after` header and waits as long as that header says. If the header is missing, it uses exponential backoff, meaning waits that grow with each attempt, from 0.5 to 8 seconds.

Code without an SDK has to supply this behavior itself. The warehouse tool needs four things:

1. Read `x-should-retry` (`true` or `false`) and obey it when present.
2. Read `retry-after` and wait the time it gives.
3. Back off between attempts when no wait time is given.
4. Stop after a retry limit.

For comparison, the SDK default is two retries.